A ski resort operator wants its December 2026 Claude spending broken out by resort, whether staff worked in projects, chats or sessions. Its developer writes Python, and the tag key in claude.ai happens to be `cost_code`.

The Usage and Cost Analytics API returns this when the cost request is grouped by chat and session tags, a beta for eligible Claude Enterprise organizations. Set `ANTHROPIC_API_KEY` to an Analytics API key, then call the Python SDK:

```python
client = anthropic.Anthropic()

rows = client.beta.organization.analytics.cost.list(
    starting_at="2026-12-01T00:00:00Z",
    ending_at="2027-01-01T00:00:00Z",
    group_by=["tags.claude_apps[cost_code]"],
    limit=1000,
)
```

The range runs from the start of December 1 to the start of January 1. An organization whose tag has a different key puts that key wherever `cost_code` appears and leaves `claude_apps` exactly as written. The response has a row for each tag value with usage or cost, plus one for usage with no value.